Services in Go, Java, C# or Rust that authenticate to Amazon Bedrock with nothing but a bearer token can use the standard Anthropic SDK client for `bedrock-mantle`. They set the address to `https://bedrock-mantle.{region}.api.aws/anthropic` and supply the token as the API key. Rust does so with `.base_url()` and `.api_key()` on `Client::builder()`. C# sets `BaseUrl` and `ApiKey` on `AnthropicClient`. Java calls `.baseUrl()` and `.apiKey()` on `AnthropicOkHttpClient.builder()`. Go passes `option.WithBaseURL()` and `option.WithAPIKey()` to `anthropic.NewClient()`. None of these can sign with SigV4.